CoCounsel Legal is the name of a connector that Thomson Reuters offers in the Claude marketplace. Its listing carries the subtitle "Thomson Reuters CoCounsel Legal, in Claude" and an "Add to Claude" button. The connector's role is to bring the Thomson Reuters product CoCounsel Legal into Claude, so that the product can be reached from within Claude.